`outcome_events`, in `commerce_common/turn.py` of anthropics/commerce-agents, stamps every `ui` event (an event carrying one enriched component) with its call id, under the name `stream_id`. It follows the `ui` event with the `tool_result`, whose `status` takes one of three values: `ok`, `error`, or `blocked`. The repository's Agent SDK runtimes run the same executor, but they return the payloads together in `result.ui` after the turn.